An agent returns tool output to Claude, then immediately appends a message adjusting effort. When does the new level start? If that user turn held nothing except `tool_result` blocks, the adjustment is deferred until a user turn brings new input. This delay is part of how the Claude API handles per-message effort, the beta `mid-conversation-output-config-2026-07-01`, in which an empty-content system message with `output_config` sets effort for the turns that come after it, on supported models and platforms.